The tooling lead at a small game studio has two wishes for Claude Code. She would like to list a handful of plugins directly in her configuration file, and she wants one demanding review command to make the model work at a different level of effort whenever someone runs it.

Claude Code 2.1.80 addressed both. It added a plugin marketplace source, `source: 'settings'`, which lets plugin entries be declared inline in settings.json. It also added `effort` frontmatter support for skills and slash commands. Frontmatter is the metadata block at the top of such a file, and an `effort` value placed there overrides the model effort level when the skill or command is invoked. She puts her plugin entries in settings.json and adds `effort` to the review command's frontmatter.